`Anthropic\Messages\RawContentBlockDeltaEvent` is the event class that carries a delta, a partial piece of content, in a stream opened with `$client->messages->createStream` in the Anthropic PHP SDK (v0.5.0+). When its `delta` property is an `Anthropic\Messages\TextDelta`, the piece is response text from Claude, available as `$event->delta->text`. Code confirms both classes with `instanceof` before it echoes anything. Streams from `->beta->messages` use the `Beta`-prefixed classes in `Anthropic\Beta\Messages` instead.

```php
use Anthropic\Messages\RawContentBlockDeltaEvent;
use Anthropic\Messages\TextDelta;

foreach ($stream as $event) {
    if ($event instanceof RawContentBlockDeltaEvent && $event->delta instanceof TextDelta) {
        echo $event->delta->text;
    }
}
```